**Q: I'm caching with Claude Haiku 4.5, and my prompt is split across lots of smallish blocks. I heard there's a size threshold. Does every block have to be big enough on its own?**

No, the threshold applies to the total. Prompt caching has a minimum content length, and it's measured as the sum of all the messages and blocks you're trying to cache, not block by block. For Claude Haiku 4.5, that content must be at least 4,096 tokens long.

So five blocks of 1,000 tokens each, all up to your cache breakpoint (the block marked with `cache_control`), add up to 5,000 tokens and qualify, even though none reaches 4,096 alone. The minimum depends on the model, so don't assume this figure carries over if you switch to a different one.